**Questions and answers: finding specialized Zoom APIs in the REST API skill**

These questions concern the `references/` directory of `build-zoom-rest-api-app`, a skill in the partner-built Zoom plugin of `anthropics/knowledge-work-plugins`.

*Where are Zoom Rooms and provisioning documented?* Both are in the Infrastructure group, as `rooms.md` and `scim2.md` (SCIM 2.0 provisioning APIs). The group also has `rate-limits.md` for rate limit details and `qss.md` for Quality of Service Subscription.

*Is GraphQL covered?* The Advanced group has `graphql.md`, and the skill marks the GraphQL API as beta. A separate example, `examples/graphql-queries.md`, shows queries, mutations and cursor pagination. Advanced also contains `ai-companion.md` for AI Companion, `authentication.md`, and `openapi.md` for OpenAPI specs, Postman and code generation.

*Does `crc.md` explain webhook validation?* That file covers the Cloud Room Connector APIs. CRC validation for webhooks appears in `examples/webhook-server.md`, an Express.js server that also performs signature verification.

*Which other products have their own file?* The Additional API Domains group includes Events, Scheduler, Tasks, Whiteboard and Clips. For video and SDKs it has video management, the Video SDK REST APIs and the Cobrowse SDK. It also covers Contact Center, Virtual Agent, quality management, workforce management, auto dialer, number management, Revenue Accelerator, healthcare, commerce and billing, Marketplace app management and Cloud Room Connector.

*What if a call to one of these APIs fails?* `troubleshooting/common-errors.md` explains HTTP status codes, Zoom error codes and error response formats, while `troubleshooting/common-issues.md` addresses rate limits, token refresh, pagination pitfalls and gotchas.